Every client project at a small web agency starts from a shared template, and the team now needs one for agents. This month's jobs range from renaming image assets for a florist to checking a dentist's opening hours online.

For Claude Managed Agents, the recommended baseline enables the prebuilt tools through `agent_toolset_20260401`, sets the toolset's permission policy to `auto`, and disables both web tools:

```json
{
  "tools": [
    {
      "type": "agent_toolset_20260401",
      "default_config": { "enabled": true, "permission_policy": { "type": "auto" } },
      "configs": [
        { "name": "web_fetch", "enabled": false },
        { "name": "web_search", "enabled": false }
      ]
    }
  ]
}
```

`default_config` applies to all the tools, and `configs` overrides individual ones. The florist's renaming agent uses the template unchanged. The opening-hours agent does need the web, so only that agent flips a web tool to `enabled: true`: `web_fetch` to read a URL, or `web_search` to find pages.